**I assumed the MCP server in Claude's Form.io plugin was something hosted in the cloud that Claude connects to. Is that how it's set up?**

No. The plugin's server, named Formio MCP, runs locally: the Claude marketplace listing for Form.io labels it "Runs on your computer." Adding the Form.io plugin therefore gives you an MCP server on your own machine. That server is only one piece of the package. The same plugin also bundles a skill library covering every endpoint in the Form.io API, along with form JSON schema guidance for generating and editing Form.io forms and resources.